A developer of a language-tutoring app is moving his Claude Managed Agents (beta) client from the simple Python streaming loop to Anthropic's reference custom tool loop. He brought along two plain functions: one that runs tools such as scheduling a lesson, and one that asks the tutor for permission.

They need converting. In the reference loop, the developer-written `call_tool` and `approved_by_user` are `async`, and the loop awaits them:

```python
approved = await approved_by_user(call.name, call.input)
text = await call_tool(call.name, call.input)
```

Each takes the tool's name and input, as before, and is now declared with `async def`. The approval function's answer becomes `allow` or `deny` in a `user.tool_confirmation` event, and the tool function's text goes into a `user.custom_tool_result`. The loop uses `asyncio` with the `AsyncAnthropic` client and answers calls side by side.